**Decision guide: which field explains a new Claude Code agent's behavior in Slack?**

When a Claude Code agent is created, the Claude API's compliance activity feed (`GET /v1/compliance/activities`) records a `ccr_agent_created` activity. Three optional fields on it answer three different questions.

**How do people reach the agent?** Look at `slack_alias`, the trigger word that routes Slack mentions to this agent. If the value is empty, bare "@Claude" mentions reach it. If the field is omitted, the agent cannot be addressed from Slack.

**Does it answer where guests or other organizations are present?** Look at `guest_policy`. It covers Slack channels that include guest users and Slack Connect channels, which are shared with other organizations. The values are "allow", "restrict" and "channel". Under "channel" the agent responds with only that channel's own content and configuration. A Slack Connect channel gets at most "channel" access even when the value is "allow". An omitted field means that the agent inherits the default policy.

**Do members review results before Claude posts them?** Look at `delegation_result_policy`, which applies to Claude Tag tasks that use a member's personal connectors and takes effect on the Enterprise plan only.

- "choice": each member chooses.
- "review": members review every result.
- "direct": reviewing every result is not offered.

The field is omitted for an agent with no value of its own. Because Owners set this policy for the whole organization on the organization-level agent, that agent is the first place to look. It is not the only place: a workspace's or channel's agent may hold a value stored earlier, and that value can still apply there.